Monthly API credits come included with the Claude Max, Ultra, and Team plans. Because they are part of the plan and aren't purchased, they can't be refunded. They also have a fixed lifetime: monthly API credits expire at the end of each billing cycle. A Claude Max subscriber with some of these credits unspent therefore has no refund to claim for them.